**Q: Found one market through Lukka's connector. How do I find others asking the same thing?**

Lukka Prediction Markets Data MCP, a read-only connector in the Claude marketplace, surfaces related markets on the same underlying question by means of embedding-based similarity. An embedding is a numerical representation of content, and similarity between embeddings indicates that two items are close in meaning. The connector's tool list includes one named `prediction-markets___GetSimilarMarkets`. Similarity is a different feature from PMCS, the Prediction Market Classification System, which the connector uses to sort events into a subject hierarchy from category down to subsector. The connector covers several venues, including Kalshi and Polymarket.